Suppose a job reads a batch of project IDs through the Claude Compliance API and one lookup fails even though the project was never deleted. This can happen because some projects in the new projects experience are not returned by the API. The failed lookup looks exactly like the usual case, in which the ID doesn't exist or the project was removed: an HTTP 404 response whose `error.type` is `not_found_error`.